**Q: What does the fto-triage memo leave unresolved for the real study?**

Anthropic's fto-triage skill, in the ip-legal plugin of the claude-for-legal repository, has Claude list the open questions that a real freedom-to-operate (FTO) study would resolve. The skill names five of them: enforceability, prosecution history, IPR (inter partes review) outcomes, license availability, and the enforcement history of the assignee. This step comes after the claim-chart first pass on the most plausible patents and before the triage memo is written. The triage lists these items as open because it is a structured first look at potentially blocking patents rather than an FTO opinion, and it never concludes that a product is clear to launch.